**How do I flag a failure now that I send status?**

*I've always marked broken tool runs with `is_error: true`. After moving to async tools on the Claude Messages API, I added `status: "failed"` as well, to be thorough. Rejected.*

Pick one field per block. A `tool_result` that has both returns the 400 error `` `status` and `is_error` cannot be sent together ``. The value doesn't matter, so `is_error: false` triggers it as well.

Keep `status` and delete `is_error`. For a failed run, `"failed"` carries the meaning by itself:

```json
{
  "type": "tool_result",
  "tool_use_id": "<id of the tool_use block>",
  "status": "failed",
  "content": "Export stopped: the destination disk is full."
}
```

A failed result still needs `content` that says what went wrong.